**We're moving off Claude Enterprise, and I work daily in a project my colleague built. Will it show up when I run the import?**

No. The import into Claude Desktop on 3P (Claude Desktop on a third-party provider) brings over only your own data, such as your own chats, projects, and project instructions. Other users' content isn't included, so ask the project's creator to import it. Projects in Claude Desktop on 3P aren't shared between users.

For projects you created yourself, you review and accept the instructions before they take effect. If a project with the same name already exists, you choose "Merge into existing" or "Keep separate." Check each project after the import.